**Support reply (illustrative): "No errors, so why do I see `thinking_mismatch_allowed`?"**

Thanks for the details. You send the beta header `thinking-binding-controls-2026-08-01` to the Claude API through a third-party library, and your responses contain this entry in `input_transformations`:

```json
{
  "type": "thinking_mismatch_allowed",
  "path": "messages.1.content.0",
  "reason": "prefix_binding_mismatch"
}
```

The entry says that a thinking block failed the prefix check, which means the content before it is not what the block recorded. Your requests leave `thinking.block_binding.prefix_mismatch_behavior` unset. In that case, some models with preserved thinking read the failing block unchanged, and it is billed. The entry shows up in no other situation. Treat it as you would `thinking_dropped` with the same reason: something on your side changed the conversation, and it is yours to fix.

You mentioned that your comparison of `system`, `tools`, and `messages` found no difference. Here is what to examine next.

1. The library. Compare the request that it sends with the one that you passed to it.
2. URLs. An image or document URL can stay the same while the content behind it changes.
3. MCP servers. A server's tool list may have changed between requests.
4. The thinking blocks themselves. One may have been left out, moved, or put back.

If your logs don't cover a request, send it again with `prefix_mismatch_behavior` set to `"error"`. The 400 error may include a sentence that says what differs, though it doesn't always.

You also asked about your second service, where there is no entry and no error, only a suspicion, and Claude Code isn't involved. Capture the request bodies of a conversation that includes a compaction or a tool change. Set aside the new turns in each body and compare the rest with the body before it.